# Planning memo: what a nightly Claude Platform administration job can automate

A platform team wants one scheduled job to handle four chores. Each was checked against the releases of December 9 and 10, 2026.

**Tag projects by department: feasible, beta.** Project tags classify a Claude Enterprise organization's usage and cost. From December 10, the Admin API let external systems list tag keys, add values to a tag key's list, and set tags on claude.ai projects. Reporting could then use the Usage and Cost Analytics API's breakdown by project and project tag, a beta for Claude Enterprise organizations with access to project tags.

**Sync office network ranges: feasible, beta.** On December 9, the Admin API gained read and replace operations for the IP allowlist of a Claude Console or Claude Enterprise (claude.ai) organization.

**Submit an overnight Message Batch without tracing noise: feasible.** The December 10 release notes stated that the Claude API emits `anthropic.messages.create` spans as it processes a batch's requests. Large batches can produce many spans, which include prompts and replies under Full content. The job turns them off by sending the batch's create request with a `traceparent` header that has the sampled flag off.

**Update telemetry destinations: needs a different credential.** A telemetry destination receives exported spans. On December 9, API keys from the Claude Console, including Admin API keys, were restricted to viewing and testing destinations. Adding, changing, disabling, or deleting one takes the Console, an admin sign-in to the `ant` CLI, or a service account's `org:admin` token. The job will use the token and run with `ANTHROPIC_API_KEY` unset, which a token or sign-in requires.